**Q: Could someone post a minimal Python snippet that asks Claude for schema-shaped JSON and skips results that aren't usable?**

Pass the schema through `output_config` and parse only at `end_turn`:

```python
import json
import anthropic

client = anthropic.Anthropic()

response = client.messages.create(
    model="claude-opus-5-6",
    max_tokens=1024,
    messages=[{"role": "user", "content": "Extract the city: Ana is flying to Lisbon."}],
    output_config={
        "format": {
            "type": "json_schema",
            "schema": {
                "type": "object",
                "properties": {"city": {"type": "string"}},
                "required": ["city"],
                "additionalProperties": False,
            },
        }
    },
)

if response.stop_reason == "end_turn":
    texts = [block.text for block in response.content if block.type == "text"]
    print(json.loads(texts[-1])["city"])
else:
    print(f"No usable output: {response.stop_reason}")
```

The first branch gathers the `text` blocks and hands the last one, `texts[-1]`, to `json.loads`. Every other stop reason lands in `else`, because the output might not match the schema. That includes `schema_enforcement_failed`, which models later than Claude 5.5 can return.